**`allowedWorkspaceFolders`: the `ro` mode in Code**

`allowedWorkspaceFolders` is a Claude Desktop managed configuration key whose listed folders can carry a `mode`, such as `ro` or `rw`. In v18.19841.1 (2026-12-01) the app began refusing changes that Claude's file tools in Code tried to make to a folder whose `mode` is `ro`. The refusal applies on a computer, or a Linux or macOS SSH host, that has Claude Code managed settings. Setting the folder's `mode` to `rw` lets Claude edit it.